"Get chat messages" is an endpoint of the Claude Compliance API. It retrieves the message history of one specific chat, together with the file metadata for that chat. The request uses the GET method, and the chat is named by its identifier, `claude_chat_id`, which goes in the URL path between `chats` and `messages`:

```
GET /v1/compliance/apps/chats/{claude_chat_id}/messages
```